**Q: What comes back from a Claude request in the Go SDK, and how should I build the prompt that goes in?**

`client.Messages.New` in the Anthropic Go SDK returns two values, a message and an error, and you should check the error before using the message. The method takes a context and an `anthropic.MessageNewParams` struct. To build the prompt, wrap your string in `anthropic.NewTextBlock`, wrap that in `anthropic.NewUserMessage`, and place the result in a `[]anthropic.MessageParam` slice.

```go
client := anthropic.NewClient()

message, err := client.Messages.New(context.Background(), anthropic.MessageNewParams{
	Model:     anthropic.ModelClaudeOpus5_6,
	MaxTokens: 1000,
	Messages: []anthropic.MessageParam{
		anthropic.NewUserMessage(anthropic.NewTextBlock("List three uses for baking soda.")),
	},
})
if err != nil {
	log.Fatal(err)
}
```

`anthropic.ModelClaudeOpus5_6` is the Go constant for `claude-opus-5-6`. The snippet imports `context`, `log` and `github.com/anthropics/anthropic-sdk-go/v2`, and Claude's reply is in `message.Content`.